On June 21, 2024, the lone developer of a chess-coaching app was hunting for a stronger model to explain blunders in plain language. Her backend called models through Amazon Bedrock, and she assumed that any new Anthropic release would reach her only after a wait, so she began sketching a migration to the Claude API.

She did not need to migrate to get the new model. Claude Sonnet 3.5 had launched the day before, on June 20, 2024, across three platforms: the Claude API, Amazon Bedrock, and Vertex AI. Anthropic described it at that release as its most intelligent model yet, a claim that applied to the lineup of that date. She could try Claude Sonnet 3.5 on Amazon Bedrock, where her app already ran. An upgraded Claude Sonnet 3.5 followed on the Claude API on October 22, 2024.